**Registering hooks through `query()` in TypeScript**

`query()` in the TypeScript Claude Agent SDK accepts a `prompt` and an `options` object, and hooks (callbacks that run on agent events) are registered in `options.hooks`. Each event name there holds an array of objects with a `matcher` pattern and a `hooks` array of callbacks. A `for await` loop reads the resulting messages. The snippet assumes that `myCallback` is already defined:

```typescript
for await (const message of query({
  prompt: "Your prompt",
  options: {
    hooks: {
      PreToolUse: [{ matcher: "Bash", hooks: [myCallback] }]
    }
  }
})) {
  console.log(message);
}
```